Every time Omar changes a prompt in his Claude ticket classifier, he reruns notebook cells by hand and pastes the scores into a spreadsheet. With three prompt designs and several configurations to try, the copying takes longer than the experiments.

Promptfoo fits this job. It is an open-source LLM evaluation toolkit that automates prompt testing across multiple configurations. The Claude Cookbook classification guide uses it to take evaluation beyond notebooks, with one setup that tests all three of its prompt approaches:

- Simple, which supplies the category definitions and the ticket
- RAG (retrieval-augmented generation), which adds similar labeled tickets as examples
- RAG w/ CoT, which also asks for chain-of-thought reasoning before the label

Omar can start from that setup in the guide's `./evaluation` directory and see how each variant performs across the full test set.